Ingrid supports a clinical research company that runs Claude Desktop as a third-party deployment. A colleague from another employer passed along a checklist for preparing laptops for Cowork under HIPAA, and she started working through it, expecting the same organization setting to take effect on her fleet.

The checklist describes the HIPAA configuration, an organization setting on Claude Enterprise plans for organizations that handle protected health information and have a Business Associate Agreement with Anthropic. That configuration doesn't apply to Claude Desktop on third-party platforms, so the Cowork (local mode) setup steps written for it aren't the starting point for her company.

Anthropic directs administrators of a third-party deployment to the "Legal and compliance" page instead. Ingrid should set the borrowed checklist aside and begin there.